**One of our skills needs Windows line endings and curly quotes left intact. How do I get it to users when scanning is on?**

Package the skill in a plugin and deliver that plugin from your organization's plugin marketplace or your organization plugins directory. In Claude Desktop on third-party (3P), skill scanning changes some characters in the text files of skills and plugins that get **Pass** or **Caution**, including line endings, curly quotes, and no-break spaces, and you can't exempt a skill from that. Plugins from your marketplace or organization plugins directory are treated differently: Claude Desktop doesn't scan them and doesn't change their files. That also means no scan checks the skill for you, so review its files yourself before you distribute it.